**Running a deployment every weekday morning**

A weekday-morning run for an agent deployment in Claude Managed Agents (beta) is expressed with the cron expression `0 9 * * 1-5` and a time zone such as `America/Los_Angeles`. When the Claude API returns the deployment, it includes the last run time and the coming ones:

```json
{
  "expression": "0 9 * * 1-5",
  "timezone": "America/Los_Angeles",
  "type": "cron",
  "last_run_at": "2026-03-16T16:00:09Z",
  "upcoming_runs_at": ["2026-03-17T16:00:00Z", "2026-03-18T16:00:00Z"]
}
```

These values make up the deployment's `schedule` field.